**`inferenceProvider`: values added in Claude Desktop v19.9903.0**

`inferenceProvider` is one of the managed configuration keys that administrators deploy to Claude Desktop. Release v19.9903.0, dated 2026-12-10, gave it two new values. The value `anthropicAws` stands for Claude Platform on AWS, and the value `anthropicGoogleCloud` stands for Claude Models on Google Cloud (Anthropic managed). A second release on the same day, v19.9903.1, made no configuration changes, so both values date from v19.9903.0.